**Can a Claude Approvals rule apply only when CI is green, or only on big diffs?**

Diff size works, but CI status doesn't. A rule in a Claude Approvals policy (`.claude/approvals.yml`) can carry a condition, and a condition can read two kinds of input:

- Facts about the pull request, such as how many lines changed, who opened it, and which branch it targets.
- A classifier's answer, meaning a model's judgment on a question such as how risky the change is.

CI results are not readable by a condition. Keep CI as its own required check in GitHub, alongside the **Claude Approvals** check, so that failing builds are handled there. Approvals is in public beta on Team and Enterprise plans as part of Claude Ship.